Some projects have to provision their Claude Managed Agents resources programmatically rather than by syncing definition files with `ant apply`, the recommended approach. PHP code can do that job, with one placement rule for production: creation happens in setup, and per-request code only starts sessions from saved IDs. A setup script of this kind calls `environments->create` and `agents->create` under `$client->beta`; `$config` and `$tools` below stand for the environment config array and the tool list.

```php
// setup only
$environment = $client->beta->environments->create(name: 'my-dev-env', config: $config);
$agent = $client->beta->agents->create(
    name: 'Coding Assistant',
    model: 'claude-opus-5-6',
    system: 'You are a helpful coding assistant.',
    tools: $tools,
);
// store $environment->id and $agent->id
```